# Post-incident write-up: a ticket-triage agent that outlived its access

**System:** a scheduled agent on Claude Managed Agents (beta), running on Claude Models on Google Cloud (Anthropic managed). A scheduled deployment starts a new session for each run.

**What happened.** The agent began closing support tickets that should have stayed open, and the on-call engineer suspected that the ticketing system's API key was exposed. She revoked the team's Google Cloud access and considered the matter contained. The session went on closing tickets, and the deployment started its next run on schedule.

**Cause.** Revoking Google Cloud access is not a kill switch. A running session and a scheduled deployment both continue until someone uses the Managed Agents stop controls.

**What contained it**

1. A `user.interrupt` event was sent to each running session, with no other event alongside it. The model response stopped immediately. One ticket update that was already in progress still went through, which is expected because a running tool call can complete first.
2. The deployment was paused, which blocked new scheduled runs. Pausing still allows manual runs, and it does not affect sessions that are already running, so step 1 was needed too. Archiving the deployment would have ended the schedule permanently, and the team wanted to keep it.
3. The key was rotated in the ticketing system, the service that issued it.

**Cleanup.** An interrupt does not undo what the agent already did or sent, so the wrongly closed tickets had to be reopened separately.

**Action items.** The runbook now opens with `user.interrupt`, treats pausing or archiving the deployment as a second required action for any scheduled agent, and includes key rotation whenever a key might be exposed.